**Q: Can I pass plain strings in the `messages` list for `client.messages.create()`, or is there a format?**

There's a format. In the Anthropic Python SDK, each item in the `messages` list is a dictionary with a `role` and a `content`. The `role` says who is speaking and is either `"user"` or `"assistant"`. The `content` is the actual text of the message.

```python
messages=[
    {
        "role": "user",
        "content": "What is quantum computing? Answer in one sentence"
    }
]
```

Choose `"user"` for human-written content that you are sending to Claude, and `"assistant"` for a response that Claude generated. Your text string goes under `content`, inside the dictionary, and the dictionary goes inside the list, even when you send just one message.